A small team runs a contract-summary tool and has been adding up each client's Claude usage by hand, then sending invoices at month end. The team would rather have those API charges land on the client's own Claude organization.

Claude Platform OAuth, currently in beta, covers this with the `billing:attribution` scope. A scope is the permission an app asks for in its authorization request. This one creates a connection that lets the app bill a customer's Claude organization for the Claude API requests that the customer directs the app to make.

The team sends one of two `scope` values to the pushed authorization request endpoint, `https://auth.claude.com/v1/oauth/par`:

```text
billing:attribution
billing:attribution offline_access
```

The second form also gets the app a refresh token. If the team's code still asks for `org:billing_attribution`, it should switch, because that older scope is deprecated in favor of `billing:attribution`.